Approval by the Food and Drug Administration (FDA) does not decide whether a product can be the thing a trial tests. Approved or not yet approved, it may be a drug, with biological products counted as drugs, an imaging intervention, or a device regulated under the Federal Food, Drug, and Cosmetic Act, intended to be administered to or used in humans. Section 6 of the NIH/FDA protocol template in Anthropic's Clinical Trial Protocol skill calls such a product the "study intervention."